**Preparation sheet: what you will be asked by `/claude-api build-eval`**

Use this sheet if you own a Claude app and have a change coming, such as a migration to a new model, a prompt rewrite or a new tool. An eval (example inputs, a way to run the app on them, and a way to grade the outputs) tells you whether that change helped, and `/claude-api build-eval` in the `claude-api` skill is the command that builds one. It runs as an interview.

**Have one answer ready.** The first question is what you want to measure. You can supply it up front, since an argument given with the command is taken as your answer.

**Have opinions if you hold them.** These decisions come to you through the `AskUserQuestion` tool, or as one short question at a time where that tool isn't available:

- which type of grader to use
- where the inputs come from
- what "good" means for your app
- which guardrails matter

You don't have to invent answers from nothing. In each multiple-choice question the assistant's suggestion sits first, marked "(Recommended)", on the reasoning that a concrete proposal is much easier to react to than an open question. Accept the defaults in seconds, or override only the one you care about.

**Set aside reading time twice.** The workflow always pauses for your sign-off on the inputs and again on the grading method. Each time it states a proposal and waits for your clear yes before building on it. Apart from those two pauses, the steps are guidance that adapts freely to your situation.